An auction-house cataloging app in Java reads the Claude API version it should send from a settings file. The developer wants one central hook to apply that choice to all outgoing calls, so the logic lives in an interceptor, which is code that can modify a request before it is sent.

With the Claude API Java SDK release for API version `2026-10-21`, the method for this job is `replaceHeaders`:

```java
request.toBuilder()
    .replaceHeaders("anthropic-version", version)
    .build();
```

Here `version` is the string loaded from settings. Replacement is necessary because this release's client puts the default `anthropic-version` header on the request before any interceptor runs. Calling `putHeader` with the same arguments leaves the default in place and adds a second value.

Interceptors written for v2 may still use `putHeader`, since the v2 backend added its default only after interceptors finished. Any such call that sets `anthropic-version` should be switched during the upgrade.